**Q: People in our Claude Enterprise org are tagging their work with cost codes. Where do I see what each code has spent?**

Look at the Spend by tag page. Under the beta of tags on chats and sessions, which Anthropic announced on December 11, 2026, users can attach a cost code such as CC-1042 to a chat, a Claude Code session, or a Cowork task. Admins then find the spend for that tagged work on the Spend by tag page, where it is shown by tag. The beta is available to eligible organizations on Claude Enterprise.